**No tool change notifications arriving from an MCP server**

If a client hears nothing when a server's tools change, two prerequisites of Model Context Protocol (MCP) version 2026-07-28 are worth checking. On the server side, tool change messages are available only when the tools capability was declared with `"listChanged": true`. On the client side, they are sent only when the `subscriptions/listen` request, which opens the notification stream, had `"toolsListChanged": true` in its filter. Even with both in place, delivery is best effort. The message these conditions control is `notifications/tools/list_changed`.